**Q: I'm new to user profiles in the Claude API and came across `enroll_end_user` while looking at Action URLs. Am I right that it means the person behind the profile signs up for a program?**

That's right. The string is the `type` value of the `UserProfileEnrollEndUserAction` object, and that object means the end-user whom the profile represents enrolls in a program. Its discriminator field looks like this:

```
type: "enroll_end_user"
```

An Action URL is a link that sends a profile's end customer to the Verification Portal, and its action describes what the person who opens it does. `UserProfileEnrollEndUserAction` is the variant that `UserProfileAction`, the type for that action, is defined as.